Amara maintains her team's MCP server and is chasing a connection bug. She wants to compare two runs of Claude Code: one that checks whether her server speaks the newer protocol version and one that never asks.

`MCP_PROTOCOL_NEGOTIATION` is the environment variable for this. It controls whether Claude Code probes servers for MCP protocol revision 2026-07-28, and it applies on the v2 MCP client runtime outside compatibility mode. There are three states:

- `legacy` turns the probe off.
- `auto` probes the server kinds that support it.
- With the variable unset, Claude Code probes those servers but can skip some of them.

```bash
export MCP_PROTOCOL_NEGOTIATION="legacy"
claude
```

For the second run, Amara sets `auto` explicitly and launches `claude` again. Leaving the variable unset would make a weaker comparison, because Claude Code can skip some servers in that state.